**I assumed that if Claude Fable 5.2 refuses a request, the API automatically hands it to another model. Isn't that the default?**

It isn't. Refusal fallbacks are opt-in on the Claude API, and a refused request without them simply stops. The recommended default applies to your code: new code targeting Claude Fable 5.2 (`claude-fable-5-2`) should include the server-side `fallbacks` parameter as a matter of course.

This is a beta feature. The parameter goes on the beta messages call and needs the beta header `server-side-fallback-2026-07-01`. In the Java SDK, that means the `client.beta().messages()` path, with these calls on the beta `MessageCreateParams.builder()`:

```java
.fallbacksDefault()
.addBeta(AnthropicBeta.SERVER_SIDE_FALLBACK_2026_07_01)
```